Diego answers first-contact tickets for a video-editing app. A wedding videographer's render keeps failing, the standard fixes did nothing, and Diego isn't sure whether to go to a more experienced colleague or straight to the developers.

Five escalation paths are defined in the customer-escalation skill of Anthropic's customer-support plugin: L1 → L2, L2 → Engineering, L2 → Product, Any → Security and Any → Leadership. L1 means frontline support and L2 means senior support.

Diego's path is L1 → L2, which runs from frontline support to senior support or technical support specialists. It applies when an issue requires deeper investigation, specialized product knowledge or advanced troubleshooting. The engineering path starts from senior support, so it isn't his first step. His handoff should contain three things: a summary of the ticket, the steps already tried, and context about the customer.